Document creation in the Box Agent runs under Box's existing Anthropic agreement, which contractually ensures that customer data isn't used for training, according to Anthropic's Box case study. The containers that execute skill code are short-lived and last only minutes. For Box's security team, the review concerned two new data paths, file upload and file download, and did not involve a new trust boundary.